**`read_only_repo_count` and `read_only_repo_ids_truncated`**

`read_only_repo_count`, found in `github_access_changes` on the Claude Compliance API's `ccr_agent_proxy_profile_updated` activity (`GET /v1/compliance/activities`), is the total number of GitHub repositories that a Claude Code agent proxy profile can read but not write to after the change. It is omitted when there were none before or after the change, or when the number is not known. `read_only_repo_ids_truncated` reports whether `read_only_repo_ids_added` or `read_only_repo_ids_removed` was capped and omits some changed repositories. That flag is not included whenever `read_only_repo_count` is not.